Why would a policy written for files on Claude Platform on AWS affect user profiles and skip file listing? IAM action matching is case-insensitive, so the letters "file" at the end of "Profile" satisfy a `*File` suffix. The pattern `aws-external-anthropic:*File` therefore reaches `CreateUserProfile`, `GetUserProfile`, `UpdateUserProfile`, and `DeleteUserProfile` along with `CreateFile`, `GetFile`, and `DeleteFile`. It misses `ListFiles`, which ends in "files". The fix, for grants and denials alike, is an explicit list of the Files API actions:

```text
aws-external-anthropic:CreateFile
aws-external-anthropic:GetFile
aws-external-anthropic:ListFiles
aws-external-anthropic:DeleteFile
```